**I've uploaded a few hundred files, but listing them shows just 20. Did the rest get lost?**

A short list doesn't mean that files are gone. The list endpoint of the Claude Files API is paginated, and what you're seeing is the first page. Each request returns at most `limit` files, where `limit` defaults to 20 and can go as high as 1,000. Results are sorted newest first, so those 20 are your most recent files.

```python
import anthropic

client = anthropic.Anthropic()
files = client.files.list()
print(files)
```

This Python call sets no `limit`, which is why the default applies. Raise `limit` to get more files per request, or move on to later pages with the response's `next_page` cursor.